**Doesn't HIPAA readiness follow the company, so it's inherited on Google Cloud?**

No. HIPAA readiness is tied to an organization, and on Claude Models on Google Cloud (Anthropic managed) it doesn't carry over from another Anthropic organization. Setup creates a new Anthropic organization for your Google Cloud project, separate from any your company already has, so readiness has to be enabled there on its own.

When you do enable it, the setting covers the whole organization and is permanent; an administrator can't disable it. Review the feature eligibility table and the list of what HIPAA readiness does not cover beforehand. The HIPAA Implementation Guide at https://trust.anthropic.com/resources describes requirements, covered features, and what to confirm with your Anthropic account representative.